Fatima builds internal automation on a Claude Code self-hosted runner. During a test she sees `Not using the self-hosted runner's model access`, and she had assumed that the runner's access to models would be used. Before asking a colleague to help, she wants the names of the controls involved.

Claude Code ties this message to two of them, one setting and one flag:

- the `allowNestedModelAccessUnderForceLogin` setting
- the `--nested-model-access` flag

Both are worth reading about, because the message relates to both. Fatima looks up each name in the Claude Code documentation and then checks how her team's self-hosted setup uses them. In her message to the colleague who manages the runner, she quotes the error text exactly and names `allowNestedModelAccessUnderForceLogin` and `--nested-model-access`.